In a code review at a telecom operator, a teammate notices that the upload-screening server for Claude crashes on any label status it hasn't seen before.

The fix belongs in the rule that reads `file.sensitivity_labels.type` in each file frame, the per-upload message that Inference hooks file checks (beta, Claude Enterprise only) send to an organization's AI security server. The field gives one of four answers: `found`, `unreadable`, `not_applicable` or `not_checked`. How the rule treats each is the operator's own policy, but it must say what happens for `not_checked` and `unreadable`, and an unknown value should be handled as `not_checked`. In Python:

```python
KNOWN = {"found", "unreadable", "not_applicable", "not_checked"}

def label_answer(frame):
    answer = frame["file"]["sensitivity_labels"]["type"]
    return answer if answer in KNOWN else "not_checked"
```

Each of the four results then needs its own explicit allow or deny decision.